Writing a runbook for a parking-garage operator, a developer needs the right sequence for swapping the gate-system key that Claude uses from Slack. Several colleagues can edit that setup, so what it pointed to last month may not be what it points to today.

The key is a credential on a Claude Tag Bundle, and the Claude Tag API (beta, Claude Enterprise organizations only) rotates it. The safe order has three steps:

1. Read the credential and check its hosts and settings, including any token endpoint. They apply to the new secret, and someone else might have changed them.
2. Send the update with the new secret. Claude Tag starts using it within about a minute.
3. Wait a few minutes, then revoke the old secret at the gate-system service.

Reading needs the `read:claude_tag` scope, and updating needs `write:claude_tag`.